To record when a Zoom meeting began, who hosted it and how long it ran, an integration reads two webhook payloads. The host and start come from the fields `host_id` and `start_time`, delivered with `id` and `topic` when the host starts the meeting; that event is `meeting.started`. The finish and length come from `end_time` and `duration`, delivered with `id` when the meeting ends; that event is `meeting.ended`. These triggers and key fields are the ones given in the event reference of the partner-built Zoom plugin for Claude.